`CLAUDE_ENV_FILE` is an environment variable that Claude Code provides to some hooks. It contains a file path where the hook can persist environment variables for the shell commands Claude runs later in the session. Only four hook events receive it: SessionStart, Setup, CwdChanged, and FileChanged. A hook that runs in PowerShell doesn't have access to it either, whether it does so through `"shell": "powershell"` or by default on Windows without Git Bash.